**Responses cut off during long thinking pauses behind a gateway**

When Claude Code aborts a response midway while the model is in a long thinking pause, silence on the stream may be the cause. In such pauses, SSE (server-sent events) `ping` events from the upstream can be all that flows, so an LLM gateway has to relay them promptly, without removing or holding them. Amazon Bedrock's binary event stream carries no pings, so a gateway translating from it, or from any similar upstream, must generate `ping` events itself to close the gap. The mechanism that ends the silent response is Claude Code's streaming idle timeout.